What kind of value does a Go program hand over when uploading to the Claude Files API? It hands over an `io.Reader`. Opening a file with `os.Open` produces one, and `defer` takes care of closing it. Passing the reader through `anthropic.File()` attaches a filename and content type, and the result fills the `File` field of `anthropic.FileUploadParams`:

```go
report, err := os.Open("report.pdf")
if err != nil {
    log.Fatal(err)
}
defer report.Close()

meta, err := client.Files.Upload(ctx, anthropic.FileUploadParams{
    File: anthropic.File(report, "report.pdf", "application/pdf"),
})
```

This code targets Go SDK 1.65.0 or later, where `client.Files` is used with no beta header.